**Evaluating Claude Sonnet 5.6 as a replacement for a model we call with thinking off. What effort level makes a sensible baseline?**

Use `low` effort as the starting point. Claude Sonnet 5.6 always thinks, so there's no thinking-off mode to carry over, and `low` effort is the recommended place to begin when you're coming from one. Before you run the evaluation on the Messages API, remove the `thinking.type` value that turned thinking off on your old model, whether that was `"disabled"` or `"between_tools"`. Code that turns off thinking fails on a model that always thinks. Low effort has the further benefit of working on both kinds of model, those that always think and those that let you turn thinking off.